**How can my code tell whether a tool call in a Claude remote session transcript is complete or was shortened by the API?**

Check the block's `truncated` flag. The Compliance API's remote session messages endpoint, offered to Claude Enterprise organizations, limits tool blocks with `tool_use_input_max_bytes` and `tool_result_max_bytes`, each 10,000 bytes by default. Any block that either cap cuts off carries `"truncated": true`.

The flag matters most on `tool_use` blocks, the ones that record a tool call. Once an input has been cut, it is no longer valid JSON, so a parser will reject it. Parse inputs only from blocks that were not truncated. When you need a cut input in full, raise `tool_use_input_max_bytes` and fetch the transcript again; `-1` gives the server maximum of about 1 MiB per string.